**Slightly nervous question: once Cowork starts browsing on my computer, can Claude get at all the accounts I've saved in my normal browser?**

Not through the built-in browser. The browser that Claude Cowork opens inside the Claude Desktop app is separate from your own browser, and Claude doesn't see your saved logins unless you choose to import them. Importing is something you start yourself with the "Import cookies" button, selecting sites one by one.

Claude in Chrome is different. That extension works in your own Chrome browser with the accounts you're already signed in to, so check which of the two Cowork is using.